The markdown results table is the claude-api skill's fallback eval deliverable for machines that have neither `node` nor `bun`, the runtimes that the skill's report builders need. It is computed from `results.jsonl`, the file of result rows that the eval runner writes. The table gives the case, the split, and for each variant the mean of the primary metric over the reps (repeated runs of a case) whose status is ok. Those means match what `trajectory/scores.tsv` would hold. The trace file paths are delivered along with the table.